If a participant in a Zoom Video SDK session can't hear the other people, audio may simply not have been started. That is the possible cause named by the Video SDK troubleshooting reference in the Zoom plugin for Claude, found in the anthropics/knowledge-work-plugins repository. The fix it gives for this case is to make the following call:

```
startAudio()
```